Searching for new-build homes and land in France, comparing them, checking them and carrying the process up to the point where the client is put in contact are all covered by one skill in the M2Immo plugin for Claude. The properties it looks through belong to the M2Immoneuf catalogue, and the skill's name is `consulter-le-catalogue`.